**I need my agent to reach a site's root domain plus all its subdomains. Is `*.example.com` in the environment enough?**

No. In Claude Managed Agents (beta), `*.example.com` in the environment's `allowed_hosts` matches every subdomain but not `example.com`, and `example.com` matches only itself, not `www.example.com`. List both forms in the `networking` config (Python):

```python
"networking": {
    "type": "limited",
    "allowed_hosts": ["example.com", "*.example.com"],
},
```

If the agent doesn't need every subdomain, list exact hosts instead. A web tool's `allowed_domains` list matches differently: there, `example.com` covers the domain and every subdomain, but no other domains.